**Letting Claude Tag act as an account that an admin signed in to**

In Claude Tag, an admin can complete a single OAuth sign-in, after which the agent acts as the signed-in account. This works for the providers shown in the custom connector form's picker and for remote MCP connectors that the organization has added on claude.ai; the remote ones also accept fixed headers in place of a sign-in. The credential type that does this is **MCP Connector**. OAuth APIs outside those two groups can't be connected with it.